**Leadership keeps asking how much of our Claude Enterprise usage comes from each business unit. Is there anything built in that slices it by categories we define ourselves?**

Yes. The feature is called project tags, and it is in beta for Claude Enterprise organizations. A project tag is a label that your organization puts on a claude.ai project, such as `cost_code` set to `CC-4410`. You tag the projects through the Admin API, and reports then group your organization's usage and cost by project tag.

Cost center is the typical example, but you can track spend by any other category, so a business unit works too. Requests to the project tag endpoints carry the beta header value `ce-project-tags-2026-10-09`.